"Administrator" has a specific meaning in Claude Platform OAuth, which is in beta. It refers to a member of a Claude organization (an organization account with Anthropic) who has either the Admin role or the Billing role. The word therefore covers two roles, not only the one named Admin. This definition applies only to Claude Platform OAuth.